**Attribution of work in Claude Tag**

Claude Tag attributes work according to where it happens in Slack. Work done in a channel is attributed to your organization's Claude identity. Work done in a direct message with Claude runs on your own Claude account. The organization's identity is provisioned by a Primary Owner or Owner during setup. Claude Tag, the integration for working with @Claude in Slack, is in beta on Team and Enterprise plans.